**A command-line request for an organization's API keys**

Fetching an organization's API keys from a terminal takes one curl command with no request body:

```bash
curl https://api.anthropic.com/v1/organizations/api_keys \
    -H 'anthropic-version: 2026-10-21' \
    -H "Authorization: Bearer $ANTHROPIC_API_KEY"
```

The credential travels in the `Authorization` header after the word `Bearer`, taken here from `$ANTHROPIC_API_KEY`. The version header, set to `2026-10-21` in this command, is optional on this endpoint and holds a string. This request reaches the Claude API's List API Keys endpoint.